**Identifying who created a chat**

A chat's creator is reported by Anthropic's Compliance API as an identifier such as `user_xyz456` and an email address such as `user@example.com`. There is one stated exception. If the request uses an API key restricted to a single organization and the creator has since stopped being a member of it, the response holds null in place of these details. The Get chat messages endpoint (`GET /v1/compliance/apps/chats/{claude_chat_id}/messages`) places the `id` and `email_address` fields inside an object named `user`.